**Only the last step is missing**

A drone-mapping service already has code that claims self-hosted work for Claude Managed Agents (beta) and assigns it to a machine near the imagery. What the TypeScript developer lacks is something to carry out the agent's tool calls for one session.

The session tool runner does that, given the session ID and a tool list: `client.beta.sessions.events.toolRunner()` (Python: `client.beta.sessions.events.tool_runner()`; Go: `client.Beta.Sessions.Events.NewToolRunner()`). Setup falls to your code. Create the `AgentToolContext`, which is the execution context for tool calls, build the list with `betaAgentToolset20260401(ctx)`, and pass it as `tools` (Go: `Tools`).

The runner also accepts `maxConcurrentCalls` (Python: `max_concurrent_calls`; Go: `MaxConcurrentCalls`), the same option that `EnvironmentWorker` has. It sets how many tool calls of a session can run at the same time. With a value above 1, the tools must be safe to call concurrently.